**Q: Doesn't the CAISey sample in the Claude for Financial Advisors onboarding have to pull one of my client records to have anything to say?**

No. The example that the plugin's onboarding shows is an education question, not a question about a client. CAISey, which is CAIS's assistant, answers it from CAIS IQ, the education content that CAIS maintains. Because the question names no client, it needs no client data at all. The demonstration shows a new advisor what CAISey can answer using CAIS's educational material alone.